**Q: Can I keep Claude Code from spinning up one specific subagent while leaving the rest alone? And what if I later decide I don't want Claude launching them through that tool at all?**

Both cases are handled with deny rules on the Agent tool, which is the tool Claude uses to start subagents.

To block one subagent, write `Agent(AgentName)`. The rule matches a single subagent by name, so `Agent(Plan)` stops Claude from starting the Plan subagent and `Agent(my-custom-agent)` stops it from starting your own subagent of that name.

For the broader block, use a bare `Agent` deny rule with no name in parentheses. It stops Claude from using the Agent tool to start the built-in subagents or your custom subagents.